An application built on `claude-mythos-preview` can give the model folders of instructions, scripts, and resources through the Claude API. The same is true for `claude-mythos-5`, `claude-mythos-5-1`, and `claude-mythos-5-2`, and in the Fable family for `claude-fable-5`, `claude-fable-5-1`, and `claude-fable-5-2`. All seven IDs are on the supported list for Agent Skills, a feature that requires the code execution tool in the request's `tools` array.